Caps in Claude Enterprise attach to groups, and they are adjusted after real usage starts to show up. A company deploying Claude Enterprise needs to choose where those caps go and name who owns the escalation. Both questions belong to one rollout decision, the fourth of five, which comes just before Visibility and is called Spend.